An IT administrator, Lucia, renamed several AWS users last month. Her script that matches agents to their creators now fails to find some of them, though the same people still hold the accounts.

The cause is probably the field that she matches on. The `anthropic_beta_bedrock_agent` data source in the public beta Anthropic Terraform provider reads a Managed Agents agent on Amazon Bedrock, and its `created_by.iam_user_actor` block describes an IAM user (an AWS user identity) with two values. The `arn` value is the user's ARN, its AWS resource identifier, at the time of the request. The `iam_user_id` value is the user's unique ID. Renaming the user changes its ARN and not its ID, so a recorded ARN can differ from the current one.

```hcl
output "creator_id" {
  value = data.anthropic_beta_bedrock_agent.a.created_by.iam_user_actor.iam_user_id
}
```

Matching on `iam_user_id` keeps the link after a rename.